Detecting when an AI agent acts outside its bounds, and responding in real time, draws on two inputs at Uber: the company's own view of agent activity and output from Anthropic's classifier. Philip Martin, Uber's CISO (Chief Information Security Officer), told Anthropic in an interview published October 13, 2026 that both can be integrated into Uber's overall detection environment, which he likened to a traditional cybersecurity one. He gave this as the reason Anthropic's safeguards are complemented by Uber's open-sourced AI Detection and Response (ADR).